There is a single opportunity to see the complete secret of a new Enterprise Admin API key: the display that follows its creation on the API settings page of claude.ai. The last step for a Claude Enterprise organization is therefore to copy the value and save it in a secrets manager. The string to copy begins with `sk-ant-api01-`.